**Session-end steps of `EnvironmentWorker`, and the one that cancellation drops**

`EnvironmentWorker` closes out the memory stores of a self-hosted Claude Managed Agents session in three steps when the session ends normally. It runs a final sync, spends up to 30 s flushing pending uploads, and removes the store directories from `/mnt/memory/`. Cancelling this SDK worker (Python, TypeScript or Go) mid-session changes only the first step: the final sync is skipped, while changed files are still uploaded and the directories are still removed. A killed worker performs none of this.